Nested values of a documented body parameter can vanish from a Claude API request when the Anthropic PHP SDK receives the same key again as an extra. The whole parameter is swapped for the extra value, which is how `extraBodyParams` treats a matching key. Query parameters should not be given twice: choose the documented parameter or `extraQueryParams`. Here `limit` is set only as a documented argument, and the extra option holds a different key.

```php
use Anthropic\RequestOptions;

$client = new Client();

$page = $client->beta->messages->batches->list(
    limit: 20,
    requestOptions: RequestOptions::with(
        extraQueryParams: ['my_query_parameter' => 'value'],
    ),
);
```